`tax-prep`, a skill in Anthropic's small-business plugin, supports docx, md, notion and canva output preferences and delivers the same accountant packet content in each. The first two yield a DOCX or markdown file. Notion yields a page created via the connector at a named destination, never overwriting. Canva yields a Canva Doc created via the Canva connector, a new design each run, named with the date, with tables turned into lists. If Notion or Canva is not connected, Claude falls back to the visual artifact, an HTML page, and says that is why.